# True or false: seven claims about replaying a Claude API conversation

These statements concern preserved thinking, the check under which a `thinking` block stays valid only if the conversation sent before it is unchanged. Assume Claude Mythos 5.2, one of the models that has it.

**1. Every field of the request body must stay constant.** False. The conversation check compares `system`, `tools` and `messages` and ignores other request parameters.

**2. All of `messages` is always compared.** False. The check restarts at the last threshold compaction block, so messages before that block are ignored. `prefix_diff.py`, the Python script that diffs consecutive captured requests, says when it compared from one.

**3. Whitespace never matters.** False. Position decides. Whitespace at the start or end of a text block is ignored, as is a text block holding only whitespace, but a change inside the text counts. `"Ship it today"` matches `"Ship it today\n"` and differs from `"Ship it  today"`.

**4. A message stored as a string may be replayed as a single text block.** True. The script also ignores smaller cases that its header lists, such as one turn split into several messages.

**5. Sorting the `tools` array alphabetically midway breaks the conversation.** False. Tools are compared as a set keyed by name, and a field left at its default is harmless as well.

**6. A tool's description can change as long as its name stays.** False. Appending "Today is 2026-09-02." to the description of `lookup_order` is a mismatch.

**7. A tool declared with `defer_loading` is permanently exempt.** False. It is ignored only while unnamed. A tool result, a tool-search result or a `tool_addition` that names it brings it into the comparison.